# Migration plan: moving Claude Platform traffic from key A to key B

**Why a migration.** Workspace `search-v1` has customer-managed key A attached, meaning Anthropic encrypts its data with a key we hold in our key management service. We want to use key B. Claude Platform doesn't let us detach A or exchange it; the one supported change is rotating key material inside A. Key B therefore needs a new workspace, `search-v2`.

**Phase 1: prepare.** Attach B to `search-v2` while it is still idle. A workspace already serving traffic can wait up to a day for a newly attached key to take effect.

**Phase 2: move traffic.** Shift all requests before touching A. Since A is in effect, disabling or revoking it makes requests to `search-v1` begin failing up to an hour later.

**Phase 3: decide what to do with A.** `search-v1` writes to a bucket we own, which has its own separate key. Disabling A affects the contents unevenly:

| Data in the bucket | Encrypted under | Once A stops working |
| --- | --- | --- |
| Sealed Safety Data | A first (by Anthropic, before writing), then the bucket's key (by the storage service) | Anthropic can't decrypt it, regardless of the bucket's key |
| Transcripts and Safety Cases | The bucket's key alone | Never covered by A |

**Not in scope.** This plan doesn't count disabling A as cleanup. Revoking or disabling a key deletes no data, leaves past reads as they were, and doesn't reach the small set of records kept outside the key. Deleting A is irreversible, so it needs a separate approval.